**Finding which RBAC Groups carry Claude Code managed settings**

To learn which of an organization's RBAC Groups have their own Claude Code managed settings, and how those groups rank against each other, one request to the Claude beta API is enough. Sending `GET /v1/organizations/claude_code/managed_settings/rbac_groups` returns those groups in order from highest precedence down. The endpoint's name is List RBAC Group Claude Code Managed Settings.